Permissions, containers and certificates each add one requirement when testing a tunnel between Claude and a private MCP server. Creating the tunnel takes a role in the Claude Console that is allowed to manage MCP tunnels. Running the containers takes Docker and Docker Compose on a machine that has outbound internet access. Generating certificates takes OpenSSL, version 1.1.1 at minimum; on Windows it is a separate install and `openssl` must be found on the `PATH`. These are the prerequisites of the MCP tunnels quickstart (Claude Platform, research preview).